Priya builds a tool that arranges conference talks under a tangle of ordering rules. She has been adding "write out your steps first" to every prompt and then cutting those steps out of the reply with string matching.

Extended thinking, available through the Claude API, fits this job better. It gives Claude enhanced reasoning for complex tasks and makes the step-by-step thought process transparent. When it is on, Claude puts its internal reasoning in separate `thinking` content blocks and draws on insights from that reasoning before writing the final response, which arrives as a `text` block.

On Claude Sonnet 5.5 (`claude-sonnet-5-5`), Priya passes these parameters to `client.messages.create` in the Anthropic Python SDK:

```python
thinking={"type": "adaptive", "display": "summarized"},
output_config={"effort": "xhigh"},
```

The `"summarized"` setting matters, because this model returns empty thinking text by default. Adaptive thinking may also skip the thinking block on easy prompts.